**Questions from a team watching its Claude Opus 4.8 token spend**

*Which control has the most direct link to cost?* The Claude API's effort parameter sets the balance between Claude's intelligence and the tokens it spends. Lower levels give up capability in exchange for faster responses and a smaller bill. Claude Opus 4.8 has five levels: `low`, `medium`, `high`, `xhigh` and `max`. The setting probably carries more weight on Opus 4.8 than on any Opus model before it, so an upgrade is the moment to try several levels.

*We have to cut tokens and can accept somewhat weaker answers. What do we pick?* That is the case `medium` is meant for on Claude Opus 4.8: cost-sensitive work where some intelligence can be traded for fewer tokens.

*Why not go straight to `low`?* Keep `low` for short tasks with a narrow scope, and for workloads where latency matters and intelligence does not.

*Can our coding agent move down too?* For most coding and agentic use on Claude Opus 4.8, `xhigh` (extra high) is both the place to begin and the best setting. For most work that depends on intelligence, treat `high` as the floor, since it balances tokens against quality.

*Does paying for `max` always buy better results?* No. Claude Opus 4.8 gains from `max` in some use cases, so it deserves a test on tasks that demand intelligence. The additional tokens may bring diminishing returns, though, and the setting sometimes leads to overthinking.

*The replies are simply longer than our interface needs. Is there a prompt for that?* A product that relies on a particular style or length may need its prompt tuned for Claude Opus 4.8. One instruction that reduces verbosity is:

```text
Provide concise, focused responses. Skip non-essential context, and keep examples minimal.
```